Imagine a streamed Claude API reply that holds a `thinking` block and some prose when the first model refuses. With the server-side fallback beta, another model carries on, and it works from the prose only. The thinking block is still there in `content` for your code to see, though the second model never read it; the same goes for every non-text block. Requests with Resumable Messages enabled follow different rules for what stays in `content`. What carries across the handover is the first model's `text` blocks.